**Administering a tenant without a seat**

A person can manage a Claude for Government tenant without holding a seat and without being a member of any organization, since neither is required for the tenant administrator list. Using Claude itself is a different matter, and it stays unavailable to that person until they join an organization. In the meantime, their entry on the tenant admin portal's Admins page reads **No organization**.